`plugin_id` and `version` are the two string path parameters of Download Plugin Version Archive in Anthropic's Plugins API for Claude Enterprise organizations:

```
GET /v1/organizations/plugins/{plugin_id}/versions/{version}/content
```

`plugin_id` holds the ID of the Plugin, which is prefixed `plugin_`. `version` holds the ID of the Plugin Version, which is prefixed `pluginver_`. The value `latest` is not accepted for `version` on this endpoint.